**`buildAndRegisterGlobal()` with `AnthropicOkHttpClient` in Java**

`buildAndRegisterGlobal()` finishes an `OpenTelemetrySdk.builder()` chain and registers the result globally. In the Anthropic Java SDK pattern for tracing Claude API calls, the chain sets a tracer provider and a W3C trace context propagator. The client is created afterwards with `AnthropicOkHttpClient.fromEnv()`, the calls follow, and `tracerProvider.close()` comes last.

```java
OpenTelemetrySdk.builder()
    .setTracerProvider(tracerProvider)
    .setPropagators(ContextPropagators.create(W3CTraceContextPropagator.getInstance()))
    .buildAndRegisterGlobal();

var client = AnthropicOkHttpClient.fromEnv();
// ... make calls ...
tracerProvider.close();
```